**"Combine the tools" in the single-agent-loop-kit**

"Combine the tools" is one of the instructions in the merge step of Anthropic's single-agent-loop-kit, which turns two subagents into one. It has three parts. Duplicate wrappers around the same API are removed. If one tool's output is always the other tool's input, a single tool is written that does both lookups and returns both results. Tools are grouped by what the user wants, not by API.